Only direct calls from Claude, not calls made by code that Claude wrote, can be async in the Claude Messages API. A developer with a slow tool who keeps hitting the 400 error ``a `tool_result` for a call made by a program`` can prevent it by making sure that Claude calls the tool itself. Two configurations of the tool achieve this: leaving out its `allowed_callers` field, or giving `allowed_callers` the value `["direct"]`.